An e-commerce manager at a cosmetics brand has a whiteboard full of AI ideas borrowed from banking and manufacturing, and few of them fit a business that sells lipstick online. She wants help spotting the applications that matter in her own trade.

One stated aim of Anthropic's "The enterprise AI transformation guide for retail" is to teach readers how to identify high-impact use cases specific to retail. The guide describes a range that runs from customer service automation and content generation to demand forecasting and inventory optimization. The first pair concerns how a retailer serves and addresses its customers, and the second pair concerns predicting what will sell and managing stock. These four mark the span that Anthropic says the guide covers, which gives the manager retail starting points to compare with the ideas on her whiteboard.